Ravi cloned an unfamiliar open-source project and wanted to know, before trusting the folder, which file would make Claude Code run automation such as pre-tool checks. His habit was to search the folder by hand.

That automation is called hooks, and the trust dialog now points to it. Claude Code 2.1.329 (November 19, 2026) added a trust dialog warning that says where a folder's hooks are declared. Ravi can read the warning, open the location it names and then decide whether to trust the folder.

The release added a second hook warning that matters to his administrator. When hooks in managed settings fail to load, a warning appears in the conversation in Claude Desktop and other non-interactive hosts. If Ravi sees that warning in a Claude Desktop session, he can report that the administrator's hooks didn't load.